**Where a Google Workspace admin finds setup steps for Claude**

An administrator who manages a company's Google Workspace may be asked to prepare it for use with Claude. There are setup steps written for that role, tied to Claude's Google Workspace connectors, the integrations that also allow live editing of Docs, Sheets, and Slides. The admin can find those steps on the Claude support site, support.claude.com, in the article titled "Use Google Workspace connectors".